Strict types are a point of pride for a fintech team, whose chat bot posts plugin publishing results to a channel. Every string from the server is parsed into a closed list of allowed values, and anything outside the list crashes the bot.

That design is fragile against the Plugins API, which serves Claude Enterprise organizations. Any string value it returns might gain new values at any time. This covers component types, `reach`, scan fields, a marketplace's `source`, and error codes. Client code should handle a value it does not recognize as it would any unknown string, without failing. For an unfamiliar error code, the bot can act on the HTTP status.

In Python, a lookup with a fallback does the job:

```python
LABELS = {"plugin_name_taken": "Name in use", "scan_pending": "Scan running"}

def label(error_code):
    return LABELS.get(error_code, error_code)
```